The length of a returned response can understate what Claude Opus 5.6 spent on it. With strict tool use or structured outputs, output token use can exceed what comes back. A limit sized to the visible JSON may therefore be too tight. Estimate the output including thinking and roughly double it, so 4,000 expected tokens suggests about 8,000. That figure goes in `max_tokens` (`MaxTokens` for C# and Go, `maxTokens` for Java and PHP).